**Measuring time to first token for streamed Claude requests**

Time to first token can be read directly from the OpenTelemetry span (beta) that the Anthropic Python SDK emits for a stream like this one:

```python
with client.messages.stream(
    model="claude-sonnet-5-5",
    max_tokens=2000,
    messages=[{"role": "user", "content": "Write a haiku about distributed tracing."}],
) as stream:
    for text in stream.text_stream:
        print(text, end="", flush=True)
```

The span is named `anthropic.messages.create`, like a non-streamed call, and `gen_ai.request.stream=true` marks it as a stream. The clock runs in seconds from the send until the first `content_block_delta` event. With streamed extended thinking, a thinking delta stops it, not visible text. The result is stored in `gen_ai.response.time_to_first_chunk`.